A genealogy research assistant sorts its saved findings into a folder per family. The developer's handler answers folder requests with a raw recursive dump, including a `.git` directory and byte counts like 5632.

The Claude memory tool recommends a tidier reply when `view` targets a directory. It opens with a header, followed by one `{size}\t{path}` line per item:

```text
Here're the files and directories up to 2 levels deep in /memories, excluding hidden items and node_modules:
5.5K	/memories
4.0K	/memories/okafor
1.5K	/memories/okafor/census.txt
```

Four rules shape the list. It descends at most 2 levels. Sizes are human-readable, such as `5.5K` or `1.2M`. A tab character separates size from path. Hidden items, meaning names that start with `.`, are left out along with `node_modules`. This format is a recommendation, and the application may return different text if it needs to.